Uncategorized transactions, suspicious duplicates and missing receipts must each be triaged or explicitly skipped by the owner before later month-end steps run in Anthropic's small-business plugin. That requirement is month-end-prep's Step 6 sign-off. Given a target month, month-end-prep produces those flags along with a reconciliation table, a profit-and-loss narrative, and a close packet made up of an XLSX and a one-page PDF. This work forms Step 1 of the close-month skill.